A nightly job at an online furniture store pulls Claude spending figures, and the engineer taking it over needs to know which credential it may run under. The job calls the Usage and Cost API, the legacy reporting API for Claude Console organizations.

Its endpoints, `/v1/organizations/usage_report/messages` and `/v1/organizations/cost_report`, are part of the Admin API and require Admin API credentials. Three kinds are accepted:

- a Console Admin API key, which looks like `sk-ant-admin01-...`
- an access token with the `org:admin` scope
- a personal or service account key scoped to the organization

With an Admin API key stored in an environment variable, the cURL call passes it in the `x-api-key` header:

```bash
curl "https://api.anthropic.com/v1/organizations/usage_report/messages?\
starting_at=2025-01-01T00:00:00Z&\
ending_at=2025-01-08T00:00:00Z&\
group_by[]=model&\
bucket_width=1d" \
  -H "anthropic-version: 2026-10-21" \
  -H "x-api-key: $ANTHROPIC_ADMIN_KEY"
```

This request returns one week of daily usage grouped by model.